**Q: Is `system` a string or an array? I've seen both in Claude API TypeScript code.**

Both forms are valid. The system prompt, meaning your standing instructions to the model, goes in the top-level `system` parameter of `client.messages.create` in the Claude API TypeScript SDK, alongside `model` and `messages`. A plain string is the short form:

```typescript
system: "You are a helpful coding assistant. Always provide examples in Python.",
```

The array form holds text blocks, and a block can carry `cache_control` for prompt caching:

```typescript
const response = await client.messages.create({
  model: "claude-opus-5-6",
  max_tokens: 16000,
  system: [
    { type: "text", text: STABLE_SYSTEM, cache_control: { type: "ephemeral" } },
  ],
  messages: [{ role: "user", content: "How do I read a JSON file?" }],
});
```

`STABLE_SYSTEM` stands for your own prompt text.